To interpret instructions, share context and coordinate tasks, agents in a collaborative system need a language that they hold in common. Structured updates in the form of events can serve as that language. Anthropic's "Building Effective AI Agents" guide calls this approach event-driven coordination and places it beside group chat orchestration and blackboard architectures as a variation of collaborative, peer-to-peer multi-agent design.